**The `completionExecutor` builder method**

`completionExecutor` gives an Anthropic Java SDK client your own executor for starting async Claude API requests, processing responses and running chained callbacks. Use it if your callbacks block, for example to query a database. The method is available in the latest version of the Java SDK.

```java
import com.anthropic.client.AnthropicClientAsync;
import com.anthropic.client.okhttp.AnthropicOkHttpClientAsync;
import java.util.concurrent.Executors;

AnthropicClientAsync client = AnthropicOkHttpClientAsync.builder()
    .fromEnv()
    .completionExecutor(Executors.newVirtualThreadPerTaskExecutor())
    .build();
```

Virtual threads require Java 21 or later. On earlier versions, pass `Executors.newCachedThreadPool()`.